Halfway through a long job, the user of a home-renovation estimator says one supplier's prices are stale and asks to stop using that site. A lead agent and several helpers for flooring, paint and plumbing are involved, and the developer would rather not start over.

A multiagent Claude Managed Agents session allows this while it is `idle`. Updating the session's tools changes the web-tool domain lists of the coordinator, the lead agent, for every thread from its next turn. Because `blocked_domains` lists union along the call path, adding the supplier to the coordinator's block-list shuts it out for the helpers as well. `web_search` and `web_fetch` each carry their own list, and one entry cannot hold both `allowed_domains` and `blocked_domains`.

The helpers, called roster agents, keep their own lists as defined at session create. The update cannot lift a restriction that lives in a helper's list.